A team whose Claude API report generator takes too long can ask five questions. Can the job be done in fewer calls? Can each response start sooner? Can the model produce fewer output tokens? Can those tokens arrive faster? Can less time go to work outside the model, such as tool execution? These questions cover the five ways to cut a task's duration, and they come from the approximate task-time equation, in which wall-clock time is calls × time to first token, plus output tokens ÷ output speed, plus everything else.